**The extraction loop in "Knowledge graph construction with Claude"**

The Python extraction loop in the Claude Cookbook guide "Knowledge graph construction with Claude" catches `anthropic.APIError` for each document, prints a message and continues. Entities and relations are stored with `model_dump()` plus a `source_doc` field naming their document. Here `extract()` is the guide's structured extraction call, and `documents` is a list of dicts with `title` and `text`.

```python
for doc in documents:
    try:
        result = extract(doc["text"])
    except anthropic.APIError as e:
        print(f"Skipping {doc['title']}: {e}")
        continue
    for ent in result.entities:
        raw_entities.append({**ent.model_dump(), "source_doc": doc["title"]})
    for rel in result.relations:
        raw_relations.append({**rel.model_dump(), "source_doc": doc["title"]})
```